**How do I know the financial model is finished enough to move on to valuation in Anthropic's initiating-coverage skill?**

The initiating-coverage skill, in the equity-research plugin of Anthropic's financial-services repository, has a six-item checklist between Task 2 (Financial Modeling) and Task 3 (Valuation Analysis). Historical financials must have been extracted, if that was needed, or provided. The Excel file must exist and open. All six essential tabs must be present: Revenue Model, Income Statement, Cash Flow, Balance Sheet, Scenarios and DCF Inputs. The model must incorporate 3-5 years of historical data, its projections must run 5 years forward, and the Bull/Base/Bear scenarios must be complete.